**Review comments on an agent briefing for a Go and Node.js service (Claude Managed Agents)**

A teammate drafted these instructions for an agent that will work in a `cloud` environment of Claude Managed Agents (beta), where the sandbox is an Anthropic-managed Linux container:

```text
1. Install Go, git, jq and ripgrep.
2. The frontend needs Node.js 24; run node as usual.
3. Run the integration tests against the local PostgreSQL and Redis.
4. If that fails, start both databases with docker.
```

**Line 1: remove it.** Go 1.27 with Go modules is pre-installed, and so are `git`, `jq` and `ripgrep` (`rg`). The utilities also include `curl`, `wget`, `yq`, `tar`, `zip`, `unzip`, `tmux`, `make`, `cmake`, `sed`, `awk`, `grep`, `vim`, `nano`, `diff` and `patch`. Should the service gain components in other languages, the sandbox already has stable Rust through rustup (Cargo), OpenJDK 21 (Maven, Gradle), PHP 8.3 (Composer), and GCC 13 and Clang for C/C++ (make, CMake, Ninja).

**Line 2: this runs the wrong version.** Plain `node` is Node.js 22. Tell the agent to switch first, in the same shell that builds the frontend:

```bash
source use-node-24
```

The package manager can be npm, Yarn, pnpm or Bun, as all four are present.

**Line 3: a step is missing.** PostgreSQL 16 and Redis 7 are installed, each with its server and its client (`psql` and `redis-cli`). Neither server is running by default, so the briefing must have the agent start them before the tests. SQLite needs a different route: it is available through language bindings, such as Python's `sqlite3` module.

**Line 4: do not rely on it.** `docker` has limited availability in cloud sandboxes, and both database servers are already installed directly.